Before running shell examples against Claude's Compliance API, put the key where they look for it:

```bash
export ANTHROPIC_COMPLIANCE_ACCESS_KEY=sk-ant-api01-...
```

The value has to come from the copy you stored in a secrets manager at creation time, because the complete string is never displayed a second time. Its `sk-ant-api01-` prefix marks it as the secret of a Compliance Access Key, the scoped credential of Claude Enterprise organizations.